**The Windows pop-up that hides**

Grace, a QA analyst on Windows, asked Claude Code to alert her when it needs attention. She keeps watching the corner of her screen and sees nothing.

Her Claude Code `Notification` hook, a shell command that runs when Claude is waiting for input or permission, uses this object in `~/.claude/settings.json`:

```json
{
  "type": "command",
  "command": "powershell.exe -Command \"[System.Reflection.Assembly]::LoadWithPartialName('System.Windows.Forms'); [System.Windows.Forms.MessageBox]::Show('Claude Code needs your attention', 'Claude Code')\""
}
```

That command opens a dialog box, which is different from a corner notification, and the dialog can open behind the terminal window. If no dialog seems to appear, Grace should test the command directly in PowerShell first. One more condition applies if she runs Claude Code inside WSL: `powershell.exe` must be available on her `PATH` through Windows interop.